**Measuring a help channel with no database**

Ingrid coordinates the internal IT help desk at an architecture firm. Requests arrive as messages in a single Slack channel, and nothing is logged anywhere else. To argue for another technician, she has been scrolling back through old messages and tallying them in a spreadsheet.

Claude Tag can chart this without any connection to an outside system, because Slack channel history is itself data. In a triage channel like Ingrid's, where incoming requests get sorted, it can chart request volume, or how long requests waited for a first reply. She mentions `@Claude` in that channel with her question, Claude reads the channel history, and a chart with a short answer lands in the thread. A data warehouse connection such as BigQuery or Snowflake is required only for charts of warehouse metrics.